**Briefing: two token pitfalls in Zoom Team Chat API apps**

*Background.* Anthropic's `knowledge-work-plugins` GitHub repository contains a partner-built Zoom plugin for Claude, which helps with planning, building and debugging Zoom integrations. Its example titled "Token Management (Team Chat API)" recommends a per-user record of three fields. They are `access_token`, `refresh_token` and `expires_at`, the last of which is held as an absolute timestamp. The access token authorizes API calls, and the refresh token is used to obtain a new access token. The example then names two pitfalls that affect users who have already authorized the app.

*Pitfall one: the refresh token can be lost.* According to the plugin's example, a refresh token can expire or be revoked. Two situations are given, and neither is an action of the developer:

- The user removes the app.
- An admin blocks the app.

Having a value in the `refresh_token` field for a user therefore doesn't show that the token still works.

*Pitfall two: a scope change can call for new authorization.* A scope is a permission that the app requests from the user. The example's warning reads: "When you change scopes, existing users may need to reauthorize." This pitfall starts with the developer's own change to the app, and it concerns people who authorized the app before that change.

*How the two differ.* The first pitfall comes from the token's expiry or from a decision by a user or an admin. The second follows from an edit to the app's scopes, and the example states its effect as something that may happen.